**No transcript for a cloud session**

An analytics product for a software team fetches transcripts as soon as it spots a new cloud session. Some fetches fail with `Remote session not found.`, and the developer is puzzled because one such session was just discovered.

The Compliance API endpoint `GET /v1/compliance/apps/sessions/remote/{session_id}/messages` returns this 404 `not_found_error` when the ID matches no readable transcript. Remote sessions are those that run in the cloud. The error has three causes:

- The session ID (`cse_...`) does not exist, or the session has been deleted.
- The session belongs to an organization the key cannot read.
- The session's `status` is still `pending`.

The last case can explain the new session. A pending session has no transcript yet, so the messages endpoint returns 404 until it starts. The remote session list shows the `status`.